**Bringing Mac values over to Linux**

Sofia's company has run Claude Desktop on third-party (3P) on Macs for a while, and a few engineers are moving to Linux. Her generated profile stores lists as quoted text, and she is drafting a script to unquote every one.

She can drop the script. The Linux managed file, `/etc/claude-desktop/managed-settings.json`, is real JSON, so array- and object-typed keys use native JSON values:

```json
{ "inferenceCustomHeaders": { "X-Tenant-Id": "acme" } }
```

String-encoded values are accepted too, which lets a profile generated for another platform be reused:

```json
{ "inferenceCustomHeaders": "{\"X-Tenant-Id\":\"acme\"}" }
```

Sofia can carry her string-encoded values into the Linux file as they are and write new entries natively. In a file she writes herself, the keys belong at the top level, named exactly as in the configuration reference.